Transcript downloads for a biotech lab's methods notebook used to hiccup now and then. Since Tuesday they fail every time, and Tuesday is when an administrator revoked an encryption key that the organization manages itself.

The Claude Compliance API returns this 503 when the transcript content of a local session (one run on a user's machine) cannot be delivered right now:

```text
Captured content is temporarily unavailable. Try again shortly.
```

Usually the condition is transient, and exponential backoff with an unchanged `page` cursor gets past it. Organizations with customer-managed encryption keys have a second cause. `GET /v1/compliance/apps/sessions/local/{session_id}/messages` gives the same body for each page containing content that the key cannot decrypt, for example when the key is disabled, revoked, destroyed or unreachable. The word "shortly" does not apply then: the error remains for as long as the key cannot be used. The lab should check the key's status in its key management service.